**No need to manage your own save file**

Ingrid, a researcher, wants her Claude Code mod (a plugin with code that draws interface) to remember a reading list. Her plan was to choose a path, write the list out by hand, and parse it on startup.

`$.store` does this job. It is a key-value store that Claude Code saves as a JSON file belonging to the plugin, under `~/.claude/plugins/store/`. Two calls cover her case. `$.store.set(key, value)` accepts any JSON value, so arrays and objects work as well as strings and numbers. `$.store.get(key)` resolves to the saved value, or to `undefined` when there is none.

```javascript
await $.store.set('reading', [{ title: 'Paper A', done: false }])
const reading = (await $.store.get('reading')) ?? []
```

The `?? []` turns a missing key into an empty list, so her code also works before anything has been saved.